A director of engineering receives a security report with no findings. Her first question is whether the code is clean or whether half of it was never looked at.

A whole-repository scan by the Claude Security plugin for Claude Code accounts for the whole repository. Every top-level directory has to be either scanned or explicitly set aside with a reason, such as being vendored code, generated code or documentation. That accounting is checked before the search begins and is not taken on trust.

To see the outcome, she opens the report, `CLAUDE-SECURITY-RESULTS.md`, and reads its Coverage section, which names whatever was left out and why. A clean result therefore tells her what was examined, and she does not have to assume it.